**`foundry` profile for self-hosted Claude Managed Agents**

`foundry` selects Microsoft Foundry as the `inference.provider` for a self-hosted Claude Managed Agents server. It supports `web_search` and `web_fetch` after web tools are turned on, and it supports async tools. Fast mode works differently there: it exists only as a separate model, every request to that model runs fast, and the price is above standard. Do not set `fast_supported` on the standard `claude-opus-5-5` model, because every turn then fails for agents that request fast mode.